**My Claude Code install on a cheap Linux VPS just says "Killed" and stops. What killed it?**

Most likely the Linux kernel did. When a machine runs out of free memory, the out-of-memory (OOM) killer terminates a process, and here it usually picked the `claude install` step that the install script runs. Small VPS and cloud instances hit this often. The script reports the cause and exits with code 137, with output like this (the line number and process ID vary by release and run):

```text
Setting up Claude Code...
bash: line 183: 34803 Killed    "$binary_path" install ${TARGET:+"$TARGET"}
Installation was killed before it could finish (exit code 137). This usually means the system ran out of memory.
Claude Code needs roughly 512MB of free memory to install. Free up memory, then run this script again.
```

Free some memory or add swap space, then rerun the installer.